**Briefing: Blank Metal's Training in Claude Code and Claude Cowork**

**The trainer.** Blank Metal is a 30-person professional services company in North America, founded in 2025. It is an AI-native engineering firm that helps enterprises move AI from pilot to production, and it runs its own operations on Claude before deploying anything for a client.

**The subjects.** Sessions cover two Anthropic products. One is Claude Code. The other is Claude Cowork, which offers agentic capabilities for non-technical knowledge work by giving Claude access to local files and letting it complete tasks autonomously.

**The scale.** More than 700 people have been trained. Chief Revenue Officer Elli Rader said in a Q&A with Anthropic, "We're up to about 710 as of June 1."

**The method.** Rader credited a big part of that scale to Lectern, a real-time live training companion that Blank Metal built internally to run these sessions. A presenter controls a shared session. Participants may follow along in real time or move through the material at their own pace. Most people keep Lectern side by side with their terminal, so they can implement what they see immediately instead of only watching a demo. Rader summarized the arrangement this way: "Claude is training people on Claude so they can build with Claude."

**The background.** According to Rader, a good amount of the team has a lot of edtech experience and has built tools and products that have taught millions of people. The firm's lead AI engineers used to be teachers.